Finding every agreement that names a certain party or contains a certain clause gets easier once those details have been pulled out and sorted into categories. The same organized information supports contract management and compliance checks, and it can feed a searchable legal database. Parties, dates, terms, and clauses are examples of metadata, and having Claude gather them from a large document set is called automated metadata extraction.